**Linking an AI assistant to a MeisterTask workspace**

For an AI assistant to work with the projects, tasks, and notes in a MeisterTask workspace, two things are involved: a connection between the workspace and the assistant, and authorization. After authorization is granted, the assistant can act on the workspace. The connection is supplied by the MeisterTask MCP server, as described on the Claude marketplace page for the MeisterTask work management platform.